**No extra content after tool results while a server tool waits**

A Claude API response can request client tool calls while a server tool call remains without a result block. In that situation the user's reply should hold nothing except one `tool_result` per client `tool_use` block. Anything placed after those results prevents the pending server tool from running and yields `was found without a corresponding ... block`. If the error text does not report an undefined tool, this case is identified by the prior response's `stop_reason` being `tool_use`.